**An unchanged ID with a later expiry time**

Between the first and second API responses of a Claude Cookbook example run dated November 24, 2025, one logged value stayed fixed and another advanced by about two seconds. The run was a Python agent on `claude-sonnet-4-6` using programmatic tool calling (PTC), in which code written by Claude calls tools from the code execution environment. The logs read:

```text
[Container] ID: container_011CVSAwq5J4vNPi3A4P2Rwh
[Container] Expires at: 2025-11-24 05:41:17.467494+00:00

[Container] ID: container_011CVSAwq5J4vNPi3A4P2Rwh
[Container] Expires at: 2025-11-24 05:41:19.266670+00:00
```

Both values describe the code execution container: the stable one is its ID and the moving one is its expiry timestamp.